A developer behind an IT help-desk bot on Google Cloud's Agent Platform has registered a storage bucket with Anthropic, sent some test prompts to Claude, and found nothing new in the bucket. He wonders whether the registration went wrong.

A missing step may explain it. With Enterprise Frontier Safeguards (EFS), the beta feature that stores encrypted copies of covered prompts and responses, setting a Cloud Storage bucket through the data controls API is only part of the job. That API, also in beta and called on the Claude API, records the bucket, but EFS doesn't use it until the project is opted in.

The opt-in procedure is described in the setup guide from the Anthropic account team. The developer should confirm that he completed it, and also check that the bot's endpoint and model are among those the guide lists as covered.